`PreModelSwitchHookInput`, the input that the TypeScript Agent SDK passes to a `PreModelSwitch` hook before a requested model switch takes effect, ends with five cost-estimate fields. Together they estimate what re-sending the conversation to the new model costs. They are the numbers `context_tokens` and `estimated_cache_write_usd`, the boolean `prompt_cache_warm`, a `cache_ttl` of `"5m"` or `"1h"`, and a `pricing` value of `"configured"`, `"catalog"` or `"default"`. None is optional.

```typescript
// Cost-estimate fields of PreModelSwitchHookInput
context_tokens: number;
prompt_cache_warm: boolean;
cache_ttl: "5m" | "1h";
estimated_cache_write_usd: number;
pricing: "configured" | "catalog" | "default";
```